**The GEO/SRA decision point in nextflow-development**

The `nextflow-development` skill from Anthropic's Bio-Research plugin places a decision point inside Step 0, the step that acquires public data. Once the study info for a GEO/SRA dataset has been fetched, the skill tells Claude to confirm two things with the user. One is which sample subset to download, if the study has multiple data types. The other is the suggested genome and pipeline. The workflow then continues to Step 1, the environment check.